**Getting MCP tools or the LSP tool through a plugin**

Tool definitions sit in the system prompt layer of each Claude Code request, so a change to that set between turns invalidates the prompt cache. Whether an MCP server causes such a change depends on tool search: deferred tools don't disturb the cache, while tools loaded upfront do when they are added or deliberately removed. The same logic applies when the server arrives through a plugin, since Claude Code handles plugins that provide MCP servers by the ordinary connect and remove rules. Claude gains the LSP tool when a code intelligence plugin is enabled.